Before sending his page on Claude to a design studio, Lucas tidies it up. He likes the bio and the work samples, but one of the listed accomplishments distracts from the rest. His first thought is to switch the whole page to private.

He doesn't need to go that far. A Claude profile lets its owner hide an individual achievement. Achievements are among the things other people can see when a profile is public, along with the username, bio, links, collections, and added artifacts. To take one out of view, Lucas opens his achievements and selects "Hide from your profile."

Claude profiles are in beta on Ultra plans and aren't available in Claude Mobile, so he makes the change at claude.ai. Having a public profile requires a Pro, Max, or Ultra plan and isn't available in all regions.